**Questions and answers about the Zoho Books listing in the Claude marketplace**

*Where is it, and how does it describe itself?*
The page is claude.com/marketplace/plugins/zohobooks. Its tagline reads "Accounting tasks made simple with Claude".

*What does connecting Zoho Books to Claude change for the user?*
The user says in chat what is needed and either gets an answer from the accounting data or has an everyday task handled. According to the listing, this removes the need to hunt through lists or open each record manually in Zoho Books.

*Can Claude produce new documents?*
Yes. From details supplied in the conversation, the plugin creates invoices, quotes, sales orders, and purchase orders.

*Who sends those documents?*
The listing has the user review them in Zoho Books first and then send them.

*Can existing records be edited or removed?*
Customers, vendors, items, and taxes can all be added, updated, or deleted. One request can carry changes to many records.

*Which tools does the plugin expose?*
There are four: `ZohoMCP_listTools`, `ZohoMCP_getSchema`, `ZohoMCP_getFeatures`, and `ZohoMCP_executeTool`. The marketplace page gives their names only, without a description of each.